**Giving Claude Cowork access to legal systems for a law firm review**

To review an external law firm's billing and budgets, Claude Cowork is more powerful working directly with the systems that a legal team already uses. The user decides what it may reach, since permissions and access are theirs to control. Each tool is linked separately through a connector, and the suggested set for this outside counsel review is iManage, NetDocuments and Microsoft 365.